**Q: Can I just leave the chart defaults alone when I deploy our MCP tunnel to a second cluster? Claude Enterprise, Helm on both.**

Leaving the defaults would put you over the limit. `gateway.replicaCount` is 2 by default, each pod counts as one tunnel client, and all installs of the tunnel may total at most three clients. Two clusters at the default make four.

Pick a `gateway.replicaCount` for each cluster before you run the Helm setup on the new one. For example, keep 2 in one cluster and set 1 in the other. If your plan changes the count in an existing cluster, apply the change in that cluster too, and use the chosen count when you set up the new cluster.